**Paging through `/v1/compliance/activities`: can I decode the cursor and build my own?**

No. The Claude Compliance API's cursors are opaque strings, and their format may change without notice, so pass them back exactly as you received them. To move forward, take `last_id` from the most recent response and send it as `after_id`. To move back a page, take `first_id` from that response and send it as `before_id`.

"Next" and "previous" follow whichever `order` you chose, because both cursors are relative to it. Also, a page can contain fewer activities than `limit` while `has_more` is still `true`, so continue requesting pages until `has_more` comes back `false`.

```
GET /v1/compliance/activities?after_id=<last_id from the latest response>
```